Claude Platform on AWS supports effort, which sets how many tokens go into a Claude response, on 15 models. The list does not change between the Messages API and Managed Agents: Claude Fable 5.2, 5.1 and 5; Claude Opus 5.6, 5.5, 5, 4.8, 4.7, 4.6 and 4.5; Claude Sonnet 5.6, 5.5, 5 and 4.6; and Claude Haiku 5.5. The Claude Mythos family has no entry on it.